The top-level `default` option of Anthropic Sandbox Runtime (srt) decides what happens to whatever no configuration section names. It takes `"deny"`, which is the default, or `"allow"`. The `"allow"` value is macOS only and needs `network.default: "deny"`, the only value that key takes. The README warns that this mode stops a command from reaching other hosts but not from writing a file that later runs outside the sandbox, such as a shell startup file.

```json
{
  "default": "allow",
  "network": {
    "default": "deny",
    "allowedDomains": ["github.com"],
    "deniedDomains": []
  },
  "filesystem": { "denyRead": [], "allowWrite": [], "denyWrite": ["~/.aws"] }
}
```